A solo developer is making a recipe-planning app and uses Claude as a coding helper while integrating the Claude API. To give Claude background, she has been pasting in long stretches of documentation written for human readers, and she trims them by hand each time. She wishes for one short guide to the API that was intended for Claude to read.

Claude Platform publishes one: the API primer for Claude ingestion. It is a concise API guide meant for ingestion by Claude, where ingestion means that the model takes the text in as reading material. It is located at:

https://platform.claude.com/docs/en/claude_api_primer

She supplies the primer's text to Claude in place of her hand-cut excerpts, then asks her integration questions. It suits the job because it is concise and because Claude is its intended reader.